`competitive-analysis.md` is the command file behind `/competitive-analysis` in the research-agent demo of Anthropic's anthropics/claude-agent-sdk-demos repository. It opens with frontmatter, a block between two `---` lines, that holds two fields, `description` and `argument-hint`. The prompt body follows, and its first line uses the placeholder `$ARGUMENTS` to refer to the user's input.

```markdown
---
description: Perform competitive analysis on companies or products
argument-hint: "<company or product name>"
---

Perform a comprehensive competitive analysis on: $ARGUMENTS
```